Marisol maintains a small program that sits in online meetings on a Linux server, and she is tired of reworking it whenever the vendor's library changes. She wants designs that survive upgrades, along with some way to cope with the parts that do shift.

The partner-built Zoom plugin in Anthropic's knowledge-work-plugins GitHub repository includes a guide for this, titled "High-Level Scenarios for Meeting SDK Linux". It covers common Zoom bot architectures and patterns that remain stable across SDK versions, with flexible approaches to handle API changes. Its scenarios include a transcription bot and a recording bot for video and audio. For the transcription bot, the guide labels initialization and JWT authentication as stable and the join fields as dependent on the version. The file is `partner-built/zoom-plugin/skills/meeting-sdk/linux/concepts/high-level-scenarios.md`.